The error `certificate signed by unknown authority`, when the tunnel client logs it, is resolved in the forward proxy setup for MCP tunnels in Claude Enterprise. Begin those instructions at **Choose what the forward proxy inspects** and follow them onward. On reaching **Continue the deployment**, select the case for a running stack. The failed setup case is for the same message in the setup component's log.